Two small startups that build gardening-advice apps have merged, and thirty engineers now need access to the surviving company's Claude organization. The operations lead also has to review who is already in it and which keys exist. Doing all of that one person at a time would fill her week.

Organization management on Claude Platform is the job of the Admin API. It covers members, invites and keys, which are the three things on her list: invites for the incoming engineers, members for the roster review, and keys for the credential check. There are two ready ways to use it. She can write a program with an SDK, or work with the CLI from a terminal.

Authentication and both styles of usage are explained in the guide at `https://platform.claude.com/docs/en/manage-claude/admin-api.md`.